"Why a conflict, when the text I'm sending is identical to what's saved?" asks the developer of a wedding-venue inquiry bot. His save request timed out on the client, he resent it unchanged, and the second try came back with a 409.

The bot is an agent in Claude Managed Agents (beta), and his request includes the optional `version` field. When supplied, `version` must be at least 1 and must equal the agent's current version. His first request evidently went through and moved the agent to a new version, so the number in the resend was stale. The API returns a 409 on a mismatch even when the submitted fields already match the stored values.

Resending the same request won't help. The fix is to reread the agent, take the current `version` from it, and retry the update with that number.